**Troubleshooting: a multi-hop question finds no path in a Claude-built knowledge graph**

**Setting.** You followed the Claude Cookbook guide "Knowledge graph construction with Claude" in Python. To query the graph, you serialize a relevant subgraph as subject–predicate–object triples and let `claude-sonnet-5-5` reason over them. A question that chains facts from different documents comes back without the connection you expected.

**Check 1: did extraction find both edges?** A question linking a mission to locations through its crew needs a person→mission edge from one document and a person→location edge from another. Print the serialized triples and look for each. A missing edge may be an extraction miss, or it may lie outside the subgraph, since the guide's serializer defaults to two hops from a center node.

**Check 2: did entity resolution join them?** Resolution merges name variants into one canonical node. When the same person survives as two nodes, both edges exist but never meet. More than one component from `nx.number_weakly_connected_components(G)` can signal variants that should have merged.

**Check 3: look at `source_docs`.** Each node of the graph `G` lists the documents that mention it, and a split entity divides that list between its nodes. This affects profiles too, because the guide's `summarize_entity(name)` function builds its excerpts from that list, reading the module-level `G` and `documents`:

```python
docs_with_entity = G.nodes[name]["source_docs"]
excerpts = "\n\n".join(
    f"[{d['title']}]\n{d['text']}" for d in documents if d["title"] in docs_with_entity
)
```

Each matching document appears as `[title]` followed by its text.

**Check 4: compare with the baseline.** The guide asks the same question with no graph context first. Reading that answer beside the one based on triples shows what the graph changed.